Reading live webpages and PDFs with Claude is possible from four platforms, and two details shape the choice among them. First, with Claude Mythos Preview the capability is offered on Microsoft Foundry and the Claude API. Second, Azure-hosted Foundry deployments are held to the basic version, `web_fetch_20250910`, which means going without cache bypass, response inclusion and dynamic filtering, the feature where Claude trims content with code. The remaining two platforms for this web fetch tool are Claude Platform on AWS and Claude Models on Google Cloud (Anthropic managed).